**Default scoring compared with adaptive scoring in Brand Voice's discover-brand skill**

Tribe AI's Brand Voice plugin for Claude Cowork ranks discovered brand material in one of two modes. Default scoring is the normal case. Adaptive scoring applies when Phase 2 triage produces zero AUTHORITATIVE sources, meaning no official, approved brand documentation was found. In that situation conversational and operational sources are the primary brand evidence.

One difference lies in the trust weight, the multiplier that each category applies to a score:

| Category | Default | Adapted | Reason given for the change |
|---|---|---|---|
| AUTHORITATIVE | 1.0 | 1.0 | Not applicable, since none was found |
| OPERATIONAL | 0.8 | 0.9 | Templates become primary explicit evidence |
| CONVERSATIONAL | 0.6 | 0.85 | Transcripts are the best signal for how the brand actually communicates |
| CONTEXTUAL | 0.3 | 0.4 | Design and competitive context is more valuable without formal docs |
| STALE | 0.1 | 0.2 | Even old docs matter more when nothing current exists |

CONVERSATIONAL gains the most, 0.25, while the other three adjusted categories each gain 0.1.

A second difference lies in explicitness, the factor that measures how directly material defines brand voice. Two of its levels go up in adaptive mode because conversational patterns then carry more prescriptive weight:

| Explicitness level | Default | Adapted |
|---|---|---|
| "Inferred from conversational patterns" | 0.2 | 0.5 |
| "Implicit patterns in templates or examples" | 0.4 | 0.6 |

The remaining explicitness levels are the same in both modes.

The switch is also disclosed. The skill tells Claude to flag it in the discovery report with this wording: "No formal brand guidelines found — scoring adapted to weight conversational and operational sources higher".